Half a year after launch, a bakery chain's managers find that Claude has stopped answering questions about oven schedules. The developer sees that the tool server is healthy and that the certificates are current.

The credential left to check is the connect token. On a Claude Enterprise MCP tunnel, this token is what lets a tunnel client (a pod or host running the tunnel stack) connect to the tunnel and receive its requests. An Owner picks its lifetime at creation from three choices: 90, 180, or 365 days. The bakery's Owner had picked 180, and requests fail once a connect token expires.

Recovery takes two people. An Owner or Primary Owner creates a new connect token for this tunnel in claude.ai, and the developer then replaces the old token with it. The same two steps are the regular upkeep for this credential.